The MCP connector, in both its Messages API version and its Managed Agents version, carries OpenTelemetry trace context from the Claude API to your MCP server. That context is a W3C `traceparent` in `params._meta` of requests such as `tools/call`. Either of two conditions causes the API to send it: your request has a `traceparent` header, or a destination receives the request's spans. A destination is the OTLP endpoint and authentication that you set up for span export.